The Autodesk Fusion connector for Claude links Claude to a live Fusion session through the Fusion MCP server. Use of this connector is subject to the Autodesk Terms of Use. The connector's listing in the Claude marketplace links to those terms at https://www.autodesk.com/company/terms-of-use/en/general-terms.